Deciding what patent filing to make belongs to the attorney or agent responsible for patent prosecution. A screening tool can supply that person with input on an invention disclosure, but it cannot stand in for them. Anthropic's invention-intake skill, invoked as `/ip-legal:invention-intake` from the ip-legal plugin of the claude-for-legal repository, is defined on those terms: it performs triage and passes its results to the responsible practitioner.